**Claude Tag bundles applied to Slack, a workspace, or a channel**

A Claude Tag bundle is a named set of access, such as connectors and allowed domains. When its **Where it applies** switch is on for Slack, a workspace, or a channel, the bundle reaches the Claude Tag sessions in that place. By default, Slack users there don't need a Claude account to ask Claude to use the bundle. You can restrict who can use Claude in Slack. Check this scope before running sessions behind the self-hosted Agent Proxy (public beta), which adds the bundle's credentials to allowed requests.